# Glossary of terms around Claude fast mode

**Fast mode.** A faster inference configuration of the same Claude model, at premium pricing, requested in the Messages API with `speed: "fast"`.

**Batch API.** Not combinable with fast mode. A workload that goes through the Batch API should be planned without it.

**Priority Tier.** A second exclusion: fast mode is not available with a Priority Tier commitment.

**`fast-mode-2026-02-01`.** The beta header that some models need on Messages API fast mode requests. Sending it doesn't guarantee a fast response. Claude Opus 4.6 lacks fast mode, yet a `speed: "fast"` request to it with this header succeeds and is served at standard speed. Claude Models on Google Cloud (Anthropic managed) rejects the same Claude Opus 4.6 request with a `400` error, even when the header is present.

**`usage.speed`.** A field in the `usage` object of a response, holding `"fast"` or `"standard"`. It describes one request only. In the Claude Opus 4.6 case above, it reads `"standard"`.

**Usage and Cost Analytics API.** The organization-wide counterpart to `usage.speed`, used to follow fast mode usage and costs across all of an organization's traffic.

**Retry setting.** The SDK option that raises, lowers, or turns off automatic retries of fast mode `429` errors. Python spells it `max_retries`, while TypeScript and PHP both use `maxRetries`. Java has `.maxRetries()`, C# has `MaxRetries`, Go has `option.WithMaxRetries()`, and Rust has `.max_retries()`. A Python caller can scope it to one request:

```python
client.with_options(max_retries=0).messages.create(
    model="claude-opus-5-5",
    max_tokens=1024,
    speed="fast",
    messages=[{"role": "user", "content": "Hello"}],
)
```